For a subtitle translation service, the month-end report has four parts: tokens consumed, money spent, current throughput ceilings, and a breakdown by client. The developer's old code got the first two from a pair of older endpoints.

On Claude Models on Google Cloud (Anthropic managed), only half of that pair exists. The legacy Usage and Cost API offers its usage endpoint and nothing else. The Usage and Cost Analytics API (beta) is available alongside it. The Rate Limits API covers the ceilings, for reading limits only, and user profiles support end-customer attribution for the per-client view. To cap spending, use the organization and workspace spend limits in the Claude Console.

Usage, cost, and rate limit endpoints use the base URL without the workspace. Usage and cost calls are allowed by `roles/claude.admin` alone among the three predefined IAM roles.